**Q: `TUNNEL_DOMAIN` and `TUNNEL_TOKEN`: where do these come from in the Claude MCP tunnels setup? Do I make them up?**

No, both are shown in the Claude Console. Open your tunnel (MCP tunnels are in research preview on Claude Platform) and look at the **Connection** section. **Domain** has the form `abcd1234.tunnel.anthropic.com`. For **Token**, click the eye icon, then copy; the value looks like `eyJ...`.

The quickstart exports them as environment variables. On macOS or Linux:

```bash
export TUNNEL_DOMAIN=YOUR_TUNNEL_DOMAIN_HERE
export TUNNEL_TOKEN='eyJ...'
```

In Windows PowerShell:

```powershell
$env:TUNNEL_DOMAIN = "YOUR_TUNNEL_DOMAIN_HERE"
$env:TUNNEL_TOKEN  = "eyJ..."
```